SKILL.md, the file that defines a skill, has four components to fill in according to the `skill-creator` skill in anthropics/claude-plugins-official. `name` is the skill identifier. `description` says when to trigger and what the skill does. `compatibility` lists required tools and dependencies, and is optional and rarely needed. The last component is the rest of the skill. Claude fills these in based on its interview with the user.